A developer-tools team wants its pull request reviewer agent to ask whether a build passed, and wants that definition kept apart from the prompt.

The definition can be a custom tool in its own JSON file, which the `ant apply` CLI command (version 1.30.0 or later) inserts into the Claude API agent's `tools` list. Saved as `agents/tools/get_ci_status.json`, it reads:

```json
{
  "type": "custom",
  "name": "get_ci_status",
  "description": "Get the CI status of a pull request",
  "input_schema": {
    "type": "object",
    "properties": {
      "pull_request": {
        "type": "integer",
        "description": "Pull request number"
      }
    },
    "required": ["pull_request"]
  }
}
```

The file sets `type` to `custom`, gives the tool a `name` and `description`, and uses `input_schema` to require one integer, `pull_request`. The frontmatter of `agents/reviewer.md` pulls it in:

```yaml
tools:
  - ./tools/*.json
```